Reviewing a colleague's pull request, Fatima notices that the JSON sent to Claude never says which model should answer. She is about to flag it as an omission. The service, a catalog tagger for an online bookstore, calls Claude on Google Cloud through the Google-managed endpoint.

Nothing is missing. In Anthropic's Messages API example for Google Cloud (Google managed), the model ID sits in the URL, just before `:rawPredict`:

```
https://aiplatform.googleapis.com/v1/projects/$ANTHROPIC_VERTEX_PROJECT_ID/locations/global/publishers/anthropic/models/claude-opus-5-5:rawPredict
```

The request body has no `model` field at all:

```json
{
  "anthropic_version": "2026-10-21",
  "max_tokens": 1024,
  "messages": [{"content": "Hello, world", "role": "user"}]
}
```

To confirm the model, Fatima checks the code that builds the address and finds `claude-opus-5-5` after `models/`.